**Somebody put "Access Transparency" on our Claude Platform agenda and I nodded along. What problem does it solve?**

It tells you when a person at Anthropic has viewed your organization's data. With Access Transparency enabled, each view of your retained covered content by an Anthropic employee becomes an audit record, an `anthropic_access` activity, delivered through the Compliance API's Activity Feed. Covered content is prompt and response content from the Claude Messages API or Claude Code sessions, subject to several exclusions. The feature is for eligible customers only, so check your contract terms or ask your Anthropic account representative whether your organization qualifies.